**Q: I run a deal team, and my worry with Claude is that every analyst will prompt it their own way and we'll end up with memos that look nothing alike. Does Anthropic's "Claude for Investing Teams" webinar deal with that?**

It does. One of the stated lessons of the on-demand webinar is how to encode your screening criteria and memo formats once, so that the whole team gets the same output. Two things are captured in that single step: the criteria used to screen deals and the format that memos follow. The session is meant for private-markets firms, including those looking to scale Claude across a team, and deal screening is one of the workflows it walks through using Claude Cowork and the Office Agents for Excel, PowerPoint, Word and Outlook.